**Q: What does "Not copied to your storage" actually turn off for an EFS workspace?**

Only Transcripts and Safety Cases. The option sits under **Safety Case and Transcript storage** in the Claude Console, and selecting it stops those two kinds of data from going to the Amazon S3 bucket you connected for Enterprise Frontier Safeguards (EFS, in beta). It doesn't stop Sealed Safety Data, which has a separate setting, **Sealed Safety Data storage**. That difference decides what you do next. If the bucket still receives Sealed Safety Data, you're finished once the option is set: don't continue with the steps for retiring a bucket, such as deleting the storage destination or removing Anthropic's access.